Lucía onboards new hires at a translation agency. Each week she messages people to ask whether they clicked the link to join the organization, and half of them forget to reply.

A developer on her team can get the answer from the Compliance API. When an organization user invite is accepted, the activity feed records an activity of type `org_user_invite_accepted`, which `GET /v1/compliance/activities` returns:

```
GET /v1/compliance/activities?activity_types[]=org_user_invite_accepted
```

The optional `invite_id` field holds the tagged ID of the invite that was accepted, so the developer can tick off entries on Lucía's list. The `activity_types[]` filter cannot be combined with `exclude_activity_types[]`, and the results are paginated, so the script continues requesting pages until `has_more` is `false`.